# What async tools add to the cost of a Managed Agents session

Async tools, a session setting in the Claude Managed Agents beta, let an agent carry on while its tool calls run. The agent writes short scripts that make the calls. The feature can raise cost along two lines: runtime and tokens.

**Runtime.** The clock follows session status. Whenever the session is `running`, session runtime accumulates, even if the agent is doing nothing except waiting for a script or for a call that the server executes. A call waiting on your client is different: after all other work has stopped and the session is idle, that wait accrues nothing.

Stopping the agent doesn't necessarily stop the clock. If a refusal or an error halts the agent, scripts that are still open can keep working, and runtime accrues as long as they do. It can accrue even during a period when the server has paused the scripts.

**Tokens.** The server supplies the agent with two tools: one starts scripts and the other waits. Each model request counts both definitions among its input tokens. Script output can also lead to further requests, because the agent can read each piece of output in a new model request.

**Budgets.** A session budget limits cost, and it has to be set in the request that creates the session, since it can't be added later. The server tests the budget at two moments: ahead of every model request, and when a script makes a call. Work that is already open can continue once the cap is reached. As a result, the session's list cost can end up above the budget.